**The "Turn on computer use?" prompt in Claude Code**

**Turn on computer use?** is a question the Claude Code CLI may ask during a task. Computer use lets Claude control apps on macOS 14 or later (Pro, Max, Ultra; public beta on Team and Enterprise). The prompt has three answers:

- **Turn on** allows computer use in all your projects, except any where you disabled it in `/mcp`. Granting macOS permissions comes next.
- **Not now** lets Claude Code ask again later.
- **Turn off** stops the question in every project until you enable computer use in `/mcp`.